Staging, production and a demo cluster each get their own settings file at a drone-survey startup. While templating the field-report writer's configuration, the developer adds a per-environment variable for "who the identity token is addressed to" and starts inventing a value for each.

One constant replaces that variable. When a SPIFFE workload authenticates to the Claude API through Workload Identity Federation, the audience of its JWT-SVID (the signed token carrying the workload's identity) is always:

```text
https://api.anthropic.com
```

That string goes in three places. It is the value of `jwt_audience` in spiffe-helper's configuration. It is the audience passed in the SPIFFE Workload API's `FetchJWTSVID` call. It is also the value of the `audience` matcher in the federation rule registered with Anthropic. The caller supplies the audience at fetch time, and it becomes the token's `aud` claim.